When the company under review operates in healthcare or services, its data pack (a standardized Excel workbook of financial and operating data) should record how many locations or facilities it has, how many providers or employees, and its volume in patients or visits. It should also show revenue per visit, payor mix and same-store growth. That list of key metrics is the Healthcare/Services adaptation of the datapack-builder skill, found in the investment-banking plugin within Anthropic's financial-services repository on GitHub.